A team may bring its own eval script for a Claude API app, written without the `/claude-api build-eval` flow. Such an eval has not had that flow's audit checks, so its test cases, the runner that executes them and the grader that scores them all need review before tuning starts. Clearing the must-pass checks ahead of round 1 does not finish the job, as they cover just part of the checklist. The full review is the eval audit performed early in `/claude-api hillclimb`.